A large software purchase has cleared legal review, and three colleagues want a briefing: a finance controller, an IT security lead and the vice president sponsoring the deal. The attorney needs to decide what goes to whom.

The stakeholder-summary skill in the commercial-legal plugin of Anthropic's claude-for-legal repository includes an audience table that answers this. By its account:

- Finance cares about total cost of ownership, renewal price risk and off-balance-sheet commitments, but not governing law.
- Security / IT cares about data handling, subprocessors, SOC 2 and where data lives. Under what it doesn't care about, the table lists "Everything else."
- An executive sponsor cares whether the deal will embarrass the company and whether legal is a blocker, and does not care about details.

The skill's premise is that different audiences need different summaries, so each of the three would get a different emphasis.